**The MCP Security IG and the Security Best Practices guidance**

The Security Interest Group of the Model Context Protocol (MCP) community authors and reviews entries in the MCP Security Best Practices guidance. As part of that work, the group liaises with external bodies on content that is specific to MCP. OWASP GenAI and CoSAI are two examples of those bodies.